**Briefing: the LaTeX to PDF plugin**

LaTeX to PDF is a plugin in the Claude marketplace, listed at claude.com/marketplace/plugins/latex-to-pdf. Its purpose is to deliver a document as a PDF, and the listing names five kinds: a resume, a CV, a cover letter, a paper and a set of slides. The route to that PDF runs through LaTeX, a document markup that is written as source text and compiled into finished pages.

According to the listing, the LaTeX source can come from either side of the conversation. Claude can write it, or Claude can take the user's own material from a link, in the form of a .tex file or a zipped project. Three steps follow in both cases. Claude compiles the source, checks the first page and the warnings, and gives the user the PDF. The check that the listing describes covers those two things, the first page and the warnings.

Two components come with the plugin, shown under the heading "What's included":

- **Pagespool for LaTeX** connects to api.pagespool.com.
- **latex-to-pdf** is the second component, written in lowercase with hyphens, which distinguishes its name from that of the plugin as a whole.

The listing carries an "Add to Claude" link, which opens in a new tab.